A landscaper wants to write to a property manager she has never met. They share no customers, nothing has happened recently that she could mention, and she wonders whether the email should invent a reason for getting in touch.

The outreach-composer skill in Anthropic's Small Business plugin, from the knowledge-work-plugins repository, covers this case in a reference file called the Slop Test, a set of checks Claude runs on each draft before the owner sees it. Sometimes a draft genuinely has no hook, meaning no signal, no connection and nothing specific. The instruction then is "Do not manufacture one." Claude is to write a shorter, honestly cold message and tell the business owner that it is cold. The Slop Test's reasoning is that pretending to have something to reference is worse than a plain cold introduction.